Having already defined a few custom tools for a brewery's assistant, a developer sits down to describe mouse clicks and typing the same way, field by field, so that Claude Opus 5.5 can operate the desktop batch-logging program. He also hopes to add an extra click parameter of his own.

That work isn't needed, and the extra parameter isn't possible. The computer use tool on the Claude API is schema-less: its schema is built into Claude's model, so he supplies no input schema and cannot modify the built-in one. One entry in the `tools` array gives Claude 17 member tools, including `screenshot`, `left_click`, `type`, and `zoom`:

```json
{"type": "computer_toolset_20260801"}
```

His effort goes into the code that performs each action. Brewery-specific operations can stay as custom tool definitions in the same `tools` array. The toolset isn't currently available in Claude Managed Agents.